**The window for returning a tool result to a run thread**

A tool result for a workflow run's thread counts only until the server archives that thread. From then on, Claude Managed Agents (beta) does nothing with the result and can respond with 400. Workflow runs execute programs that an agent writes to coordinate many agents, so one thread can be waiting on you while the others keep the session `running`. For that reason, answer the moment the call comes in instead of holding it for `session.status_idle`.